**How to plan credentials before serving one Claude Enterprise MCP tunnel from two Kubernetes clusters**

Running a single MCP tunnel on two clusters lets it keep serving when one cluster stops. Each cluster gets an install, meaning its own copy of the tunnel stack deployed with the Helm chart. Before deploying the second install, settle these credential questions.

1. **Give each cluster its own connect token.** Don't copy the first cluster's token into the second. A separate token per install means that an Owner can later revoke one cluster's token on the tunnel's page while the other cluster stays connected.

2. **Decide where the certificate authority (CA) comes from.** An install that is set up with a setup token adds a CA to the tunnel. A tunnel holds two CAs at most, so every such install uses up part of a very small allowance.

3. **Share your own CA between the clusters.** When both clusters use one CA that you supply, the tunnel keeps room for a later CA replacement.

4. **Check the replica total.** Choose `gateway.replicaCount` (2 by default) for each cluster so that all installs together run no more than three tunnel clients, one per pod or host.

After deployment, you can list the credentials in each cluster, using that cluster's context:

```bash
kubectl -n mcp-tunnel get secrets
```

By their starting names, `tunnel-connect` holds the connect token and `tunnel-ca` holds your own CA. These names change when you replace a connect token or your own CA. With this plan, the connect token differs from cluster to cluster and the CA is the same in both.